Worktree isolation in Claude Code became stricter in version 2.1.325. An isolated worktree session or agent is now refused `git bisect run`, `git maintenance register|start` and `scalar`'s set-up commands, and it is told what still works. EnterWorktree changed in the same release: it refuses a `WorktreeCreate` hook path that goes through a symlink inside the project. The fix is to have the hook print the real path.